Three restaurant chains use a menu-planning app that runs on Claude Platform, and the largest has asked to keep the storage in its own cloud account. The app's lead developer is unsure which company builds what.

Enterprise Frontier Safeguards (EFS) supports this arrangement with a customer-held bucket, and it splits the work in a fixed way. The app vendor's organization registers the chain's bucket, which can be Amazon S3 or Google Cloud Storage. The chain creates that bucket in its own account, along with any encryption key. Once that is done, the vendor links a workspace to the chain as a customer.

So the developer's tasks are registration and workspace linking, while the chain's cloud team handles creating the bucket and the key. During the beta, the vendor talks to its Anthropic account team before attaching the bucket or registering the key.